A data analyst is asked why the morning page counts fewer data problems than the number of mismatches the join found. She needs to know which kinds of mismatch get a row number.

Claude for Manufacturing's `morning-plant-pulse` skill sorts mismatched keys by class number and routes each class before any row is numbered. Six classes go straight to the numbered **Data problems** table and into its count: class 1 (orphan), class 2 (format drift), class 3 (leading zeros), class 4 (revision suffix), class 5 (case and whitespace) and class 8 (duplicate key).

Class 7, date window, is handled differently. It goes to the coverage line in the freshness banner and is not a numbered row. Class 6, the genuine one-sided record, has a rule of its own. The principle is that a list of data problems holds problems.